Someone in trade support has the ledger entry for a disputed foreign-currency trade but nothing yet from the trading records. He needs the trade behind it, with its dates and the exchange rate applied. The second step of the break-trace skill, in the GL Reconciler plugin of Anthropic's anthropics/financial-services repository, gathers exactly that.

The skill tells Claude to pull the subledger side of a reconciliation break through the subledger MCP, fetching the transaction that matches the general ledger line. The details to retrieve are the trade id, the trade and settle dates, the counterparty, the source feed and the FX (foreign exchange) rate used. With those in hand, the transaction can be compared with the ledger entry in the skill's third step, where a different date or rate may turn out to be the cause.